The `brief-section-drafter` skill in the litigation-legal plugin of Anthropic's claude-for-legal repository won't write an England & Wales trial witness statement governed by PD 57AC, but it lists five tasks Claude will take on instead. Claude can prepare question prompts that elicit the witness's actual recollection, capture and organize what the witness says in their own words, generate the list of documents the witness was shown, run a PD 57AC compliance checklist against a statement the witness has drafted, and draft the solicitor's certificate of compliance.